**We run a multi-turn chat with Claude on Amazon Bedrock. Does a cache point cover just the message it sits in, or earlier turns too?**

Earlier turns are covered as well. A cache point, the part that tells Claude to cache its work on everything before it, can span multiple messages, and assistant messages count. That lets prompt caching store a whole conversation history up to the marker. In Python:

```python
messages = [
  {"role": "user", "content": [{"text": "Summarize this: ..."}]},
  {"role": "assistant", "content": [{"text": "Here is a summary ..."}]},
  {"role": "user", "content": [
    {"text": "..."},
    {"cachePoint": {"type": "default"}}
  ]}
]
```

Here the work for all three messages is cached and can be reused by a follow-up request, provided that history is sent again unchanged.